An engineering director, Olumide, has approved rewriting an inventory system in another language. His worry is that months from now nobody will be able to say when the work is finished, other than by gut feeling.

The Claude Code Migration Kit answers this with a "judge": a single harness that evaluates the original code and the port on equal terms. Until a judge exists, the kit says, the migration has no exit condition. Once it exists, "are we done?" gets a mechanical answer instead of a feeling.

The reasoning, in the kit's `prompts/00b-judge-setup.md`, is that the original code is the executable spec and the judge is how you query it. Timing matters too. The kit tells Olumide's team to build the judge early, while the old code still runs and before anything has been translated that could bias the work.